Users of a genealogy site can ask an agent to search hundreds of scanned census pages. The developer wants to watch one helper at work, reply when a helper calls a tool, and offer a Cancel button.

Claude Managed Agents (beta) runs this as a workflow run, an execution of a program that the agent writes to run many agents. Each agent works in its own session thread, which the server creates as the workflow needs it. The developer can list, read, and stream those threads like any child thread. Their tool calls can be answered from the primary stream, which is the session's event stream.

Cancel works through the agent: to stop a run's threads, you ask the agent to stop the run. When the agent stops it, `workflow_run.status_ended` arrives with `result` `{"type": "stopped"}`.